**A device-deployed settings file doesn't follow a session to Anthropic's VMs**

A managed settings file placed on an employee's laptop has no effect on Claude Code work that runs on Anthropic-managed VMs, even when the employee starts that work from Claude Desktop on the same laptop. Policy for such work has to arrive as server-managed settings, the kind set in the admin console. The sessions that behave this way are Claude Desktop's cloud sessions.